A legal operations specialist is asked by an attorney where last week's element mapping was saved and how the tool knew which header to stamp on it.

The `/claim-chart` skill, in the litigation-legal plugin of Anthropic's repository anthropics/claude-for-legal, begins by loading the user's role, work-product header, decision posture and document storage from this file:

```
~/.claude/plugins/config/claude-for-legal/litigation-legal/CLAUDE.md
```

The save location depends on whether a matter is active. With an active matter, outputs go to the matter's folder:

```
~/.claude/plugins/config/claude-for-legal/litigation-legal/matters/<matter-slug>/claim-charts/
```

In that case the skill also appends a one-line entry to `history.md`, so the specialist can look there for a record of the run. When no matter is active, the chart is written to the practice-level `claim-charts/` folder instead.